**Q: I'm getting signature/JWT errors in my Android Zoom Meeting SDK integration. Where does the Zoom plugin send Claude for that?**

To two other files in the same plugin. The routing notes of the `zoom-meeting-sdk-android` skill, part of the partner-built Zoom plugin in anthropics/knowledge-work-plugins, tell Claude to chain with further material when signature or JWT mistakes come up. The first is the plugin's OAuth skill, referenced as `../../oauth/SKILL.md`. The second is the Meeting SDK signature playbook, referenced as `../references/signature-playbook.md`. Both paths are written relative to the Android skill. The note itself reads: "For signature/JWT mistakes, chain with [../../oauth/SKILL.md] and [../references/signature-playbook.md]."